`{"type": "disabled"}` is a permitted `thinking` value on a Claude API fallback credit retry (beta) when the refused request left out `thinking`. The retry then includes:

```json
{"thinking": {"type": "disabled"}}
```

This isn't allowed if the retry also leaves out a field under the `server-side-fallback-2026-07-01` rule. That rule lets a token from a request with this beta drop `thinking`, `output_config.effort` or `output_config.task_budget` when the fallback model rejects the value.